**89% active usage in eight weeks**

Eight weeks after a company-wide launch, 89% of licensed employees were actively using the AI tool their employer had rolled out, according to an Anthropic case study. The tool was Claude Enterprise, bought through AWS Marketplace with the aim of reaching the whole workforce. The employer was Jamf, the large North America-based software firm whose business is securing and managing Apple devices for over 70,000 customers around the world.